Of the seven packages in Anthropic's C# SDK workspace, five are providers for particular platforms (Bedrock, Foundry, Vertex AI, AWS and Google Cloud) and one holds MCP helpers. The remaining package is the core SDK itself. A C# developer who wants that core SDK, rather than a provider or the helpers, should look for the package in anthropics/anthropic-sdk-csharp that is called simply Anthropic.